**`listen.trusted_proxies` for Claude apps gateway on Google Cloud**

`listen.trusted_proxies` in `gateway.yaml` lists the addresses of whatever sits in front of Claude apps gateway. In the Google Cloud worked example, which is not a supported production deployment, the entries depend on the front end:

| Front end | Entries |
| - | - |
| Cloud Run reached directly, no load balancer | `169.254.0.0/16` |
| Internal Application Load Balancer in front of Cloud Run | `169.254.0.0/16`, the proxy-only subnet's CIDR, the load balancer's IP address |
| GKE internal Ingress, class `gce-internal` | The proxy-only subnet's CIDR, the Ingress's IP address |